**Two entries in Office, one history**

Seeing the Claude add-in listed twice in Office, with a single chat history behind both entries, points to a duplicate install. Both entries load from `https://pivot.claude.ai` and so use one shared store on the device. The cause is a Claude for M365 store install running alongside a sideloaded manifest, and the recommended step is to keep only one of them so users aren't confused.